Viktor maintains his company's internal Claude Code plugins in a folder on disk that serves as a local marketplace. After an update, Claude began asking before editing a plugin that he has switched on and uses daily.

In Claude Code v2.1.339 or later, the folder of an enabled plugin that loads in place from a local marketplace is a protected path. When Claude Code is started inside that folder, the protection applies to the plugin's components. Writes to protected paths follow the permission mode: prompted in `default` and `acceptEdits`, routed to the classifier (the reviewing model) in `auto`, denied in `dontAsk`, and allowed in `bypassPermissions`.

One detail matters when Viktor plans changes first. When `plan` mode routes protected-path writes to the classifier, an edit to the plugin's files can prompt him instead, so he should stay nearby to answer.